**I thought permission info only came with built-in tool calls in Claude Managed Agents. Do MCP and custom tools have it too?**

They do. All three tool-call events carry the `evaluated_permission` field.

On `agent.tool_use`, emitted for built-in tools, its value is `allow`, `ask` or `deny`, and an `evaluation` field usually accompanies it. `agent.mcp_tool_use`, emitted for MCP tools, works the same way. Since `evaluation` is usually present rather than always present, treat it as optional when parsing.

On `agent.custom_tool_use`, the field has a practical job for your client, because your code is what runs a custom tool. Read `evaluated_permission` to see whether to run the call and send back a `user.custom_tool_result` event.